The transcription cell (Step 3) of the Claude Cookbook's Deepgram notebook, a Python example published April 10, 2024, sends audio to Deepgram before Claude generates interview questions from the text. For people who are already Deepgram users and hit an error in this cell, the notebook names the two most common fixes. The first is updating the installed `deepgram-sdk` package. The second is checking how many credits are left in the Deepgram account. The notebook's own install line for the SDK includes the upgrade flag:

```python
%pip install deepgram-sdk --upgrade
```